Pressed for time, an equity research assistant copied his list of required topics and reused it word for word as the grading criteria. One item reads "named-operator economics," and almost any paragraph mentioning a company satisfies it.

For Outcomes in Claude Managed Agents (beta), where a grader agent checks a writer agent's artifact against a rubric, each criterion should be checkable, and the rubric should always be more specific than the task. The task, which the writer reads, can stay brief. The rubric, which the grader reads, pins down what counts.

The Claude Cookbook example shows the difference. Its task says "named-operator economics." Its rubric turns that into GAAP net loss from a 10-K or 10-Q, cited to the filing on sec.gov. With that wording, the grader caught a press-release exhibit cited where a 10-K was required, and the writer found the right document.